**Finding the outbound host for a Mantle deployment**

To see which host Claude Desktop on 3P (the third-party inference setup of Claude Desktop) reaches with the Amazon Bedrock Mantle provider, look at the **Egress** section of the in-app configuration window, which includes it automatically. A deployment that sets `inferenceBedrockBaseUrl` connects to the host given there. Otherwise the connection goes to `bedrock-mantle.<region>.api.aws`, with the AWS region filled in. That default host sits in the `.api.aws` zone, which has no FIPS endpoint variant.